Who sets the executable bit on an agent's skill files depends on who fetched them. In Claude Managed Agents with a self-hosted sandbox, the `ant` CLI and the SDK mark downloaded skill files executable for you, while a hand-written skills download has to set permissions on its own. To leave the job to the SDK, pass `client` and `session_id` together to `AgentToolContext(workdir=, client=, session_id=)`. It places each skill under `{workdir}/skills/<name>/` ahead of the first tool call.